**Which Anthropic agreements apply if we turn on signing in with Claude? I figured the Commercial Terms were the whole story.**

The Commercial Terms of Service are only part of it. Signing in with Claude, including sign-up from a connector, is a Beta Service provided under two things: your agreement with Anthropic, of which the [Commercial Terms of Service](https://www.anthropic.com/legal/commercial-terms) are one example, and the [Service Specific Terms](https://www.anthropic.com/legal/service-specific-terms). Read both. "Beta Service" here means prerelease software: endpoints, parameters and behavior can change while the beta runs, and the service might not be suitable for production use.